AWS is where storage setup happens for Enterprise Frontier Safeguards (EFS) on Amazon Bedrock, in place of the steps described for Claude Platform. A platform saves the bucket and key on each end customer's Bedrock project, not on its account:

```bash
aws bedrock put-project-data-retention-storage \
  --project-identifier "$PROJECT_ID" \
  --model-provider anthropic \
  --storage-destination customer_managed \
  --storage-configuration "kmsKeyArn=arn:aws:kms:us-east-1:111122223333:key/1234abcd-12ab-34cd-56ef-1234567890ab,s3BucketArn=arn:aws:s3:::amzn-s3-demo-bucket,s3BucketOwner=111122223333" \
  --region us-east-1
```

A `ConflictException` means that Anthropic's approval hasn't reached AWS yet, so the platform tries again in a few minutes.